**Object identification from examples with Claude's vision**

Object identification from examples is a vision technique described in the Claude Cookbook notebook "Best practices for using vision with Claude" (published May 8, 2024, code set to `claude-opus-5-5`). Reference images, meaning pictures of known items, are passed in the prompt along with a target image, the one you are asking about. Claude uses the information in the references to answer questions about the target. The notebook's demonstration supplies pictures of different types of pants and asks which type appears in another photo.